**The owner's control over a shared skill or plugin**

The owner of a shared skill or plugin in a Claude Team or Enterprise organization controls both its updates and its audience. When the owner saves a new version, everyone it is shared with gets the update automatically at next use. The owner can revoke someone's access at any time. Access is also removed automatically if a recipient leaves the organization.